SVG images, Mermaid diagrams and markdown text documents are the three kinds of output named by the tools on one Claude marketplace listing. The tool for SVG drawing is `draw_svg_image`, the one for Mermaid diagrams is `generate_mermaid_diagram`, and the one for markdown documents is `create_markdown_text_document`. All three belong to Goodnotes, whose listing offers these tools.